A consultant scoping a project for a crypto lender wants to know which costing tasks she cannot hand to Claude Code, so she can plan manual time for them.

The tres-cost-basis skill in the TRES Finance plugin lists five cost basis features that exist in the TRES Finance backend but are not exposed through the MCP GraphQL API, the interface that the skill calls. The skill cannot perform them:

1. The per-wallet reallocation flow
2. Viewing raw inventory queue details
3. Short position / loan queue management
4. Cost basis calculation internals
5. Internal transfer cost basis mapping

When a user asks for any of these, the skill tells Claude to direct them to the TRES Finance dashboard or to suggest exporting the relevant cost basis report for offline analysis.